One Anthropic SDK lets an application use message threads (beta) on the Claude Messages API yet leaves thread management to the developer. There, application code must create the thread on the first turn, omit `system` and `tools` from continue requests, and resend the full conversation if the thread is lost, since no helper does so. The SDK that offers the `thread` parameter without the thread helper is the Rust SDK.